**Using a gcloud access token to read an external key config**

An operator with gcloud application-default credentials can print an access token inline and send it in the `Authorization` header to fetch a CMEK external key config. The request needs the Google Cloud project in `ANTHROPIC_GOOGLE_CLOUD_PROJECT` and the config's ID in `EXTERNAL_KEY_ID`.

```bash
curl https://claude.googleapis.com/v1/projects/$ANTHROPIC_GOOGLE_CLOUD_PROJECT/locations/global/claudeOrganization/invoke/v1/organizations/external_keys/$EXTERNAL_KEY_ID \
    -H 'anthropic-version: 2026-10-21' \
    -H "Authorization: Bearer $(gcloud auth application-default print-access-token)"
```

That command is how Get External Key, a beta Claude API organization endpoint, is called on Google Cloud (Anthropic managed).